A developer helping a small sales team has heard that a smaller model can consult a larger one mid-task, and asks what passes between them and who finishes the job. The advisor strategy in Claude Managed Agents works this way in the setup Shahboz Ibragimov of Anthropic's Japan team described on October 16, 2026. His email-reply agent, Henji, runs on Sonnet. When it hits a decision it can't make alone, it asks Opus, the larger model, which serves as the advisor. The advisor reads what Henji has done so far and sends back one of three things: a plan, a correction or a stop signal. Henji then finishes the draft itself, and the draft goes to Ibragimov for his review.